**A required status check for Claude Tag's pull requests only**

A required status check can enforce a second approval on Claude Tag's pull requests without affecting those that people open. You build and maintain the check, then require it in a branch protection rule or ruleset on each branch Claude opens pull requests against. One example is a GitHub Actions workflow that fails on pull requests authored by `claude[bot]` until two people have approved, and passes on human-opened ones. On GitHub Enterprise Server, match your own app's `<slug>[bot]` login instead. Also enable dismissing stale approvals on new commits.